One way to judge whether the foundational controls around AI agents need more work is to ask the security team about its confidence in detection. Would it learn within an hour that an agent had gone rogue, and could its members take time off without concern that agent misbehavior was going unnoticed? If the team is unsure, the controls require further effort. This two-question test is offered in Anthropic's guide "Zero Trust for AI Agents."